**The upgrade procedure and the reason for it**

To upgrade in the openshell-policy setup of anthropics/claude-quickstarts, the README gives this order: stop the poller, wait until workers are idle, restart, run `make test`, `make check` and `make enforce-check`, and only then start the poller again. The care is needed because the restart stops every sandbox through OpenShell's Docker driver and affects each worker, whose connection runs through the restarted component. It also discards the log buffer, leaving an audit gap for every sandbox the collector was following, and shrink (the removal of unused rules) will not accept a window with a gap in it. That component is the OpenShell gateway.